Porting a Claude fast mode client from one language to another means renaming the setting that decides how often a rate-limited (`429`) request is retried automatically. A Go program uses `option.WithMaxRetries()`, while Rust calls `.max_retries()` and Java calls `.maxRetries()`. In C# the name is `MaxRetries`. TypeScript and PHP share the form `maxRetries`, and the Python SDK names it `max_retries`. Left alone, each Anthropic SDK retries up to two times.